After many years of writing software by hand, a veteran programmer sees colleagues adopting AI tools and cannot tell where to begin or whether she must copy their methods. Boris Cherny, creator of Claude Code, asked for advice for people like her in Spotify's Office Hours interview, and Niklas Gustavsson, Spotify's Chief Architect and VP of Engineering, gave it. First, "focus on the types of problems that you're able to solve." Second, "give it a shot and find a way that you can use those tools in the way that you like." His reasoning came from his own case: he found that he cared about solving problems more than about the method, and that AI agents let him solve ones he could not solve before. Gustavsson stressed twice that the transition is personal, saying that different people would have to make it in different ways.